**Reading, adding, updating and deleting common area settings**

Working with the settings of a Zoom Phone common area involves a separate granular OAuth scope for each operation. Fetching them uses `phone:read:list_common_area_settings`, adding one uses `phone:write:common_area_setting`, changing one uses `phone:update:common_area_setting`, and removing one uses `phone:delete:common_area_setting`. A full scope string ends in `:admin` or `:master`, as in `phone:update:common_area_setting:admin`. The partner-built Zoom plugin in anthropics/knowledge-work-plugins documents these in its `granular-scopes.md` reference.